**Model lookup card: does this Claude model think between tool calls?**

Interleaved thinking lets a model reason about each tool result before it acts again, so an agent can revise its plan as findings arrive. Find the model, then read the matching note.

| Family | Versions | Note |
| --- | --- | --- |
| Claude Fable | 5, 5.1, 5.2 | A |
| Claude Mythos | 5, 5.1, 5.2, Mythos Preview | A |
| Claude Opus | 4.6, 4.7, 4.8, 5, 5.5, 5.6 | A |
| Claude Sonnet | 4.6, 5, 5.5, 5.6 | A |
| Claude Haiku | 5.5 | A |
| Claude Opus | 4.5 (`claude-opus-4-5-20251101`) | B |
| Claude Haiku | 4.5 (`claude-haiku-4-5-20251001`) | B |

**Note A.** Interleaving comes with adaptive thinking. It is the default on the Messages API. On Managed Agents, which sets adaptive thinking itself, it is always on.

**Note B.** Two ingredients are required together: extended thinking, which is deprecated, and the beta identified by the header `interleaved-thinking-2025-05-14`. These models do not interleave with only one of the two.

The card answers where thinking can appear, and it says nothing about whether a model can string tool calls together. Claude chains calls with or without interleaved thinking, so a successful multi-call run on Claude Haiku 4.5 does not prove that interleaving was active.